The per-variant `metrics` value, written `variants[].metrics` in the hillclimb state schema (v2), serves only as a fallback. The renderer uses it for a metric that never shows up in the `scores` of any example, such as a `train_score` taken from `summary.json`. Once a metric appears per row, meaning in some example's `scores`, the renderer ignores the variant-level value for that metric. An adapter therefore cannot override row-level results by writing a different number on the variant.